Priya, an office manager, likes to kick off long jobs and then quit every program before lunch. She plans to do the same with a file cleanup by Claude, reasoning that work happening in the cloud shouldn't depend on what is open on her machine.

For local files, it does. A Claude task that runs in the cloud reads and writes the files on her computer through the Claude Desktop app. That sets two conditions: she has to start the task from the desktop app, and she has to keep that app open while it runs.

The same arrangement limits how far Claude can go. It reaches only the folders Priya has connected, and only with the permissions she has set, so a folder she never connected is out of its reach.